**Runbook: from baseline transcripts to a registered grid**

This sequence covers the work between the baseline runs and the first grid probe of an eval-driven Claude cost search. The grid has model tiers as rows and effort levels as columns, and a cell is one tier at one effort.

1. **Open the baseline transcripts.** The repeats run to establish the noise bar are already paid for. Record the output-token share and the number of turns per task.
2. **Run the old model at a different effort.** One or two cheap cells reveal effort sensitivity. With step 1, this completes the round-0 diagnostic.
3. **Keep the billing texture from step 2.** The texture is the token profile that a run bills. A low-effort texture from the old model is also the input to the cost-plausibility screen, the test that decides which tiers get a row.
4. **Project each candidate tier's low cell.** Multiply the tier's token prices by the low-effort texture.
5. **Confirm that effort matches.** If the only texture on hand is the baseline's own-effort one, discount it by the effort ratio measured in round 0 before comparing against the bar. Without the discount, the low cell is overstated by roughly that ratio, and at this stage an overstatement favors dropping a tier, an error that stays silent.
6. **Resolve doubt toward inclusion.** The screen is one-sided on purpose, so an uncertain tier keeps its row.
7. **Write it down.** Add the screen's verdict and the basis for it to the pre-registration, alongside the quality floor, before round 1 begins.